**Centralized Management: prerequisites for organization-spanning keys**

Centralized Management left beta on December 8, 2026. It made it possible to create Admin API keys at admin.claude.com that work across every organization belonging to a parent organization. Two conditions applied: the parent organization had to be enrolled in Centralized Management, and it had to include a Claude Enterprise organization. Both were required before these cross-organization keys could be created.